Four minutes after asking Claude in Slack to review a month of vendor threads, Rashida has an acknowledgment and then silence. Her quick question yesterday was answered directly, so the procurement analyst suspects this request has stalled and considers sending it again.

She is using Claude Tag, Claude working inside Slack channels, and its response depends on the size of the ask. Questions and one-off requests get a direct reply. A longer task gets a checklist instead, which lists steps such as "Done: Read 14 open threads". After acknowledging a longer task, Claude may go quiet in the thread while the work happens.

Rashida should watch two things: the working indicator at the bottom of the thread and the checklist. Those are where progress shows. A quiet stretch after the acknowledgment can simply be the work in progress, with the result posted to the thread afterward.